Dmitri's company intends to use Claude Cowork through an outside provider's platform instead of directly through Anthropic. As the cloud engineer on the project, he has been reading general Cowork material and wondering whether anything is written specifically for an arrangement like his.

There are two such documents. "Cowork on third-party platforms" is a guide devoted to that arrangement. A separate guide, "Claude Cowork Security Overview (Third-party platforms)," covers security for the same situation. Dmitri would read the first for his own planning and pass the second to whoever reviews security, keeping in mind that they are distinct guides and not two names for one.

Both are linked from the reference list on the "Set up and govern Cowork" page of Claude Academy, which gathers resources for rollout teams.